# The threat model of an MCP Registry token in CI

A namespace in the MCP Registry (in preview) groups servers under a common prefix, such as `io.github.<org>/*` for a GitHub organization. When a GitHub Actions workflow authenticates to an organization namespace, the registry token that results is not limited to the server in that repository. It can publish, and overwrite, any server under the prefix. Whichever token a workflow authenticates with should be handled as a high-value credential.

The useful question is who can cause code to run in a job where the secret is exposed. With default settings the answer is every repository writer, through branch or tag pushes, and not just the organization's Owners. A plain repository secret therefore hands publish access to everyone who has write access. External contributors are in a different position: by default, pull requests from forks get no secrets and cannot push branches, so they reach the token only through a misconfiguration, namely a `pull_request_target` publish workflow that checks out PR-head code, or self-hosted runners for the publish job on a public repository.

Three GitHub controls close the gap, listed from weakest to strongest:

1. Keep the token as an Environment secret instead of a repository or organization secret.
2. Limit the environment to the default branch and/or release tags with a deployment branch rule, and require pull request reviews on that branch.
3. Add a required reviewer to the environment, so that each publish waits for a person's approval.

The first control is easy to misread. Only a job that declares `environment:` can read an environment secret, yet the key gives no protection by itself. GitHub creates a missing environment on first run with no protection rules, and the job keeps receiving ordinary repository and organization secrets. Protection comes from placing the token on the environment and configuring it.